**Python example for saving an EU-only EFS bucket and key?**

*Claude models on Google Cloud, EU multi-region endpoints only. Unsure how the payload identifies the region.*

The region name is the dictionary key, in both `external_key_ids` and `buckets`. For Enterprise Frontier Safeguards (EFS, in beta, which Google Cloud calls Preview), call the data controls update in the Python SDK with the number of the project that calls Claude:

```python
import anthropic

project_number = "123456789012"

client = anthropic.Anthropic()

controls = client.beta.organization.providers.google.projects.data_controls.update(
    project_number,
    cmek={
        "type": "enabled",
        "external_key_ids": {"eu": "ekey_011CZkZFr7KpXc4nMgSvQh3w"},
    },
    storage={
        "type": "enabled",
        "buckets": {
            "eu": {
                "project_number": "BUCKET_PROJECT_NUMBER",
                "bucket_name": "YOUR_BUCKET_EU",
            },
        },
    },
)

print(controls)
```

A US setup uses `"us"` in the same two places. Omit `cmek`, the customer-managed encryption key settings, if you created no key. The call needs an admin access token, because a Console Admin API key can't save buckets or keys.